"My login keeps getting rejected," writes a dispatcher at a regional bus operator. The depot's support engineer holds a key for the depot's own organization only, and assumes that an attempt which never completed leaves nothing the key can read.

It does leave something. In Claude Platform's Compliance API, the Activity Feed copies failed sign-ins to linked organizations, meaning the organizations under a parent organization. The two copied types are `sso_login_failed` and `magic_link_login_failed`. The email address decides where they go: the organizations of the member with that email address each get a copy.

The engineer calls `GET /v1/compliance/activities` with the depot's key and passes those two values in the `activity_types[]` filter. A `created_at` window (`created_at.gte` and `created_at.lt`) narrows the result to the dispatcher's shift. Failed sign-ins from before December 2026 have no copies.